A `session.error` on the first turn with a model can follow what looked like a successful provider change on a self-hosted Claude Managed Agents server. That is how a model missing from your account shows up. The log line that you check after changing the settings and restarting confirms something narrower, namely that a credential for the provider was found. With `inference.provider` set to `bedrock`, it reads:

```text
level=INFO msg="upstream credential resolved" provider=bedrock
```